**Q: How do I tell AWS that Zoom may use the role I created for Video SDK recordings?**

Give the IAM role a trust relationship. For Cross Account Access, the role-based authentication method of Zoom Video SDK BYOS (Bring Your Own Storage), it looks like this:

```json
{
  "Version": "2012-10-17",
  "Statement": [
    {
      "Effect": "Allow",
      "Principal": {
        "AWS": "Zoom_ARN"
      },
      "Action": "sts:AssumeRole",
      "Condition": {
        "StringEquals": {
          "sts:ExternalId": "YOUR_ZOOM_ACCOUNT_ID"
        }
      }
    }
  ]
}
```

Zoom's ARN is the AWS principal, and it is allowed to perform `sts:AssumeRole`. The `StringEquals` condition limits that permission to cases where `sts:ExternalId` equals your Zoom account ID. According to the BYOS guide in the Zoom plugin for Claude, setting the External ID to your Zoom account ID prevents the confused deputy problem.